Adaptive thinking is the thinking mode of Claude Opus 4.8. In this mode the model decides how much to think, and the effort parameter steers that decision. On the Claude API, effort for Claude Opus 4.8 defaults to `high`. Adaptive thinking is distinct from extended thinking, which is the manual `budget_tokens` mode found on earlier Claude models.